Play-by-play feeds arrive in large blocks at a cricket recap service built on Claude Haiku 5.5. The developer wants prompts to stay under 100,000 tokens, where the model's long context prices begin, and treats the point at which history gets summarized as a hard cap.

It is not a cap. Compaction at a token threshold on the Messages API runs at the first request whose whole prompt has already reached the trigger, so the latest block can carry the prompt past it. The summary is then written from that prompt plus 44 tokens.

Anthropic's October 21, 2026 test on Claude Haiku 5.5 added 10,000 tokens of filler with every user turn. The summary's prompt ran up to 7,269 tokens over the trigger, and a 90,000-token trigger produced a largest prompt of 97,269 tokens. The recap service should leave headroom sized to its own feed blocks.